**Compliance API capture of local sessions under ZDR and HIPAA readiness**

The Compliance API changes what it captures from local sessions (sessions on users' machines) according to the data arrangement in place. A local session for which zero data retention (ZDR) is in effect is not captured. For an organization with HIPAA readiness enabled, the API captures local sessions from Cowork and Claude Code only, and it stores their transcripts for 30 days.